Work begun in Claude Code while a session is on its way to the background used to complete where nobody could see it. From October 9, 2026, a turn or `!` command started during that transition gets stopped instead. This came in Claude Code 2.1.296 as a change to how the `←` key behaves.